**Q: Is there anything on the Claude marketplace for people who analyze sites with Microsoft Clarity?**

Yes. The Claude marketplace on claude.com lists a plugin called Clarity Insights Skills - Automations.app. It is a bundle of 17 Agent Skills, which its listing describes as advanced skills for Microsoft Clarity (MSFT) insights. Each skill in the bundle handles one kind of Clarity analysis and has its own name, such as `clarity-cohort-mix-decomposition` for explaining shifts in aggregate behavior rates or `clarity-element-area-disambiguation` for reading click maps against area maps. The plugin's page on claude.com has an "Add to Claude" link.